**Q: So the `as-tool/` folder in the single-agent-loop-kit support-desk example is a separate run, not part of the returns-fold one?**

Correct. `examples/support-desk/example-run/as-tool/` in `anthropics/single-agent-loop-kit` records a second run, made one day after the 2026-10-08 run that folded the returns subagent. It tests a different change: the `diagnostics` subagent is called as a tool.

Two other details separate it from the first run. It used seventeen eval tasks where the earlier run used twelve, and it started from a fresh baseline of its own. The folder has its own `README.md` describing that run. Like the rest of `example-run/`, it is meant to be read after you have done your own audit of the Tamberwick Home example.